# Support thread: "I changed only the model name, and thinking turned on"

**Developer:** My curl job called the Claude Messages API with `claude-opus-4-8` and never sent a `thinking` field. After I swapped in `claude-opus-5-6`, the model began thinking. Is that a bug?

**Reply:** It is expected. Claude Opus 4.8 and Claude Opus 4.7 read a missing `thinking` field as no thinking. Claude Opus 5, Opus 5.5, Opus 5.6 and Claude Sonnet 5.6 read it as adaptive thinking, exactly as if you had sent `{"type": "adaptive"}`.

**Developer:** Then I'll cap it. I added `budget_tokens` from an old snippet, and now I get a 400.

**Reply:** That parameter no longer exists on your model. It was removed for Opus 4.7 and later, Sonnet 5 and later, and Claude Fable and Mythos 5/5.1/5.2, and all of them return a 400 when it is sent. On Opus 4.6 and Sonnet 4.6 it is deprecated. Adaptive thinking is the mode to use on Fable and Mythos 5/5.1/5.2, Opus 4.6+ and Sonnet 4.6+. On Opus 5.6 you steer thinking depth through `effort`.

**Developer:** Does `effort` go inside `thinking`?

**Reply:** No. It has its own top-level object, `output_config`. The `display` option is the one that sits within `thinking`. This request shows both:

```bash
curl https://api.anthropic.com/v1/messages \
  -H "Content-Type: application/json" \
  -H "x-api-key: $ANTHROPIC_API_KEY" \
  -H "anthropic-version: 2026-10-21" \
  -d '{
    "model": "claude-opus-5-6",
    "max_tokens": 16000,
    "thinking": {"type": "adaptive", "display": "summarized"},
    "output_config": {"effort": "high"},
    "messages": [{"role": "user", "content": "Plan a three-step data migration"}]
  }'
```

Replace `high` with the effort level that suits the job.